**Meeting several customization needs at once in Claude Code**

A developer might want three things in one project: Claude aware of the codebase's commands, replies that lead with the result, and formatting that runs after every edit. No choice among features is forced, because Claude Code's customization options combine. The knowledge goes in CLAUDE.md, the manner of responding comes from an output style such as the built-in Concise, and the step that must never be skipped is handled by a hook.